**Grouping requests at a proxy behind the Claude apps gateway**

Grouping traffic by developer at your own proxy relies on the identity headers the Claude apps gateway adds when that upstream has `forward_user_identity: true`, available from Claude Code v2.1.233 on the gateway. `x-claude-gateway-user-id` carries the identity provider's subject, while `x-claude-gateway-user-email` and `x-litellm-end-user-id` carry the email if there is one. Headers that Claude Code itself sends can't serve this purpose, because no upstream gets the `x-claude-code-*` family from the gateway, including `x-claude-code-session-id`.